Green test results can mislead. If a test has been relaxed so that it succeeds regardless of what the code does, running the suite still shows a pass. Catching this requires looking at what changed, including changes to the tests. In Claude Code, a verification skill covers the gap: alongside running the suite, it goes through the diff to confirm that no test was weakened to produce the pass.